After a crypto library was trimmed from a car wash kiosk vendor's build, its checker for Anthropic's access records kept passing and ran suspiciously fast. The line responsible was `all(ok(k) for k in required)`, which Python evaluates to `True` for an empty list.

For the Access Transparency transparency log (beta, Compliance API), an empty set of required keys never counts as a pass. Keys with unsupported algorithms are left out of the required set, so a verifier that supports none of the algorithms requires nothing. It must then reject the newly fetched checkpoint, the log's signed statement.

```python
if not required:
    raise SystemExit("no required key: reject checkpoint")
```

The checkpoint is also rejected when a required key has no signature line, when its signature does not verify, or when the key is missing from the verifier key set.